Before changing anything about a mounted repository, the Go service behind a chess-training site needs that mount's identifier. All it has on hand is the session that was started to clean up the puzzle-generator code.

In Claude Managed Agents, a mounted GitHub repository is a session resource with an ID of its own. The beta Go SDK method `client.Beta.Sessions.Resources.List` returns a session's resources when given the session ID and a params struct, left empty here:

```go
listed, err := client.Beta.Sessions.Resources.List(ctx, session.ID, anthropic.BetaSessionResourceListParams{})
if err != nil {
    panic(err)
}
repoResourceID := listed.Data[0].ID
```

The resources are in the result's `Data` field, and each has an `ID`; `listed.Data[0].ID` reads the first entry's. That value is what `client.Beta.Sessions.Resources.Update` expects as its positional argument, for instance when rotating the repository's authorization token.